While splitting a long `main.go` into smaller files, the maintainer of a Go ferry-timetable chatbot loses track of which package supplies which tracing name. The new files refer to `otel` and `propagation` with no imports for them.

OpenTelemetry tracing code for the Anthropic Go SDK draws these names from two import paths. `go.opentelemetry.io/otel` provides `otel.SetTracerProvider`, `otel.SetTextMapPropagator` and `otel.Tracer`. `go.opentelemetry.io/otel/propagation` provides `propagation.TraceContext` and `propagation.HeaderCarrier`.

```go
import (
    "go.opentelemetry.io/otel"
    "go.opentelemetry.io/otel/propagation"
)
```

A file that registers the propagator needs both, since `otel.SetTextMapPropagator(propagation.TraceContext{})` uses a name from each. That call lets the SDK send the `traceparent` header that Claude API spans need in order to join a trace. A file that starts the application's own span with `otel.Tracer("my-service").Start(ctx, "summarize_issues")` takes that name from the first path, while injecting trace context into raw HTTP headers uses the second.